`anthropic_cookbook` is the metadata key that the Claude Cookbooks contributing guide uses to tag Managed Agents with a cookbook's name. Contributors are asked to pass it on every `agents.create` call so that the maintainers can see which cookbooks people run. Because sessions inherit the tag from their agent, `sessions.create` needs nothing added.

```python
agent = client.beta.agents.create(
    name="cookbook-data-analyst",
    metadata={"anthropic_cookbook": "claude-cookbooks/data-analyst-agent"},
    ...
)
```